A telecom tooling team has code on both github.com and a company GitHub Enterprise server. For consistency, the developer's script prefixes every repository name with its hostname, producing entries like `github.com/acme/api`.

That prefix is wrong for github.com. In the Claude Tag API (beta, Claude Enterprise organizations only), a Bundle's repository entries use `host/owner/repo` and `host/owner/*` for a GitHub Enterprise host, and `host` is never `github.com`. They mean the same as `owner/repo` (one repository) and `owner/*` (every repository the GitHub App reaches in that organization), but on the Enterprise host.

The script should add a host only for Enterprise repositories:

```json
{"repositories": ["acme/api", "git.example.com/network/router-tools"]}
```

Here `repositories` is the write access list, the only list that takes host-prefixed entries.